New commits on your branch, a merge from the base branch to clear a conflict, and replies to review comments can all appear on a pull request without a prompt from Claude Code. Claude can likewise resolve threads, re-request reviews on GitHub, leave a single comment that summarizes its review, address the findings it considers real problems, and tackle failing checks, re-running failed ones on most hosts. These unprompted actions belong to a watch started by `/ship` or `/steward` when the session's permission mode is auto mode.